**Where the content of a weekly status already lives**

Most of a weekly status has been written down before anyone starts on the report. Decisions sit in the week's threads, and open items sit in the tracker. What remains is to pull them together and compare what the threads say with what the tracker shows. That collecting and checking is the job a Claude Tag routine takes over: with Claude in the team's channel as @Claude and the tracker connected, it runs the gathering on a schedule.